**Cache misses after "tidying up" old timestamps**

A developer sees stale time notes such as "20 seconds elapsed" and "45 seconds elapsed" piling up in a Claude conversation's history and writes code to strip them before each request. That cleanup changes earlier content, so the cached prefix stops matching and prompt caching on the Claude API loses its hit. The stale notes should be left untouched, with the current value placed after the newest user message. This append-only pattern is the correct way to maintain an elapsed-time clock, the running time display shown to the model.